**Worked example: a monthly rewards rollup in TRES Finance**

Suppose wallet 123 receives many small ETH rewards. With the tres-rollup-rules skill from the TRES Finance plugin for Claude Code, Claude could propose this rollup rule, which consolidates matching sub-transactions into one entry per month:

```json
{
  "name": "ETH rewards wallet-1 (monthly)",
  "interval": "MONTH",
  "createdBy": "AI",
  "rule": {
    "internalAccountId": 123,
    "assetId": "ethereum_native",
    "platform": "ETHEREUM",
    "balanceFactor": "INFLOW",
    "fees": "EXCLUDE",
    "subtxType": "REWARD",
    "bufferInDays": 2
  }
}
```

The first five fields in `rule` are the required ones: the integer `internalAccountId`, the asset key `assetId`, the `platform` enum, `balanceFactor` (INFLOW or OUTFLOW) and `fees` (INCLUDE, EXCLUDE or ONLY). The optional `bufferInDays` here waits two days for late-arriving transactions; its default is 0.

`subtxType` takes a value from the FinancialAction enum:

```
TRACE_TRANSFER, TOKEN_TRANSFER, NATIVE_TRANSFER, DELEGATION, UNDELEGATION,
VEST, UNVEST, VALIDATOR_CREATION, REWARD, COMMISSION, GAS, FEE,
EXCHANGE_WITHDRAWAL, EXCHANGE_DEPOSIT, EXCHANGE_TRANSFER, EXCHANGE_BUY,
EXCHANGE_SELL, EXCHANGE_LOAN, EXCHANGE_SETTLEMENT, REBATE, FIAT_TRANSFER,
BURNED, ROLLUP, ROLLUP_FEE, PLUG, GROUP, FUNDING, INTEREST,
TRANSFER_DELEGATION_REWARD, REEVALUATION, PAYMENT, BANK_DEPOSIT,
BANK_WITHDRAWAL, MINING_REWARD
```

Claude must pass the proposal through the rollup_review gate, the skill's validation at Step 2.5, before showing it. It then delivers an HTML report and a proposal table, explains why it suggests the rule, adds a short conversational summary, and holds the create mutation until the user explicitly approves.

To see later which raw transactions were aggregated, the user opens the Rollup Breakdown report in the TRES dashboard, because the TRES Finance MCP connector does not provide that detail.